Clean rollbacks and trustworthy attribution both come from putting a single Claude API cost change in each diff and measuring it before starting the next. Which change goes next is a separate question from which one promises the most savings. Expected savings pick the shortlist and steer eval spending. The sequence itself runs from quality-neutral changes, called free wins, to effort and budget settings, and finally to the model. A cheaper model ranked first on savings therefore still waits until the end of this application order.